**One monthly pot for a whole team**

Amara leads a platform group of twelve, and her department gives the group one monthly amount for Claude. The administrator of their Claude apps gateway had been dividing that amount into twelve personal limits. Heavy users ran out while light users left money untouched.

Pooled group budgets fit this arrangement. Claude Code 2.1.316 (October 31, 2026) added them to the Claude apps gateway: one monthly budget that a group's members share. The administrator sets it with `pooled_budget` on the spend limits admin API.

The pool does not replace personal limits. It sits on top of each member's own limit, so both are in force. Amara's administrator sets `pooled_budget` to the department's monthly amount for the group and then chooses each member's own limit without having to make the twelve add up to it.